**We're an in-house team. Is the stakeholder-summary skill going to ask me to pick a matter every time?**

Not under the default settings. The skill, in the commercial-legal plugin of Anthropic's claude-for-legal repository, tells Claude to check `## Matter workspaces` in the practice-level CLAUDE.md, the plugin's configuration file. If `Enabled` is `✗`, which is the default for in-house users, the skill uses practice-level context and the matter machinery stays invisible.

The question only comes up when matter workspaces are enabled and no matter is active. In that case Claude is told to ask which matter the summary is for and to offer two answers: say `practice-level`, or run this command with the matter's slug:

```
/commercial-legal:matter-workspace switch <slug>
```